An intern at an animation studio is asked to produce a list of who has which role in Claude Enterprise. A colleague offers the existing audit credential, reasoning that something unable to change anything must only see settings.

Read-only does not mean metadata-only here. The `read:org_audit` scope on an Enterprise Admin API key covers every read endpoint of the Compliance API. In an organization where the Compliance API is enabled, the key therefore reads members' own content: chats, files, projects, artifacts, and session transcripts. The scope is intended for security audits, and that reach is part of it.

A role list needs far less. The `read:members` scope lists and looks up members and invites, and it reads roles and their permissions. The primary owner, who can select any scope, can create a key with `read:members` alone for the intern's task.